**Q: I'm designing a schema for Claude's structured outputs and figured I'd throw in a dozen extra fields in case we want them someday. Any harm in that?**

Yes: extra fields make Claude's replies slower and more expensive. A JSON schema for structured outputs, the Claude API feature where you send a schema in the request's `output_config` parameter, lists the fields you want and the type of value in each, such as text or a number. Include only what your app needs.

Take an app that sends tenants' messages to Claude Opus 5 (`claude-opus-5`) and gets repair tickets back. It needs four fields: `unit` (the apartment), `trade` (the kind of worker to send), `urgent` (whether the worker must come right away) and `summary` (a short description). Its schema lists those four and nothing else.